A multiplayer word game labels its Claude traffic for the studio's gateway with both a team tag and a feature tag. The developer's trick was to spell one header name two ways, `X-Label` and `x-label`, so that both lines were sent. On the `anthropic` Python SDK 1.x only one value arrives.

Version 1.x matches header names case-insensitively when merging `default_headers`, `extra_headers`, `with_options(default_headers=...)` and `ANTHROPIC_CUSTOM_HEADERS`. A later entry replaces an earlier header of the same name whatever its casing, including headers that the SDK sets itself, and `omit` removes one the same way. Code that relied on both lines sends one comma-joined value instead:

```python
default_headers={"X-Label": "puzzles,hints"}
```

Header values of type `bytes` now raise, so they must be decoded. Here `build_id` is a `bytes` value:

```python
extra_headers={"X-Build": build_id.decode()}
```

Projects without duplicate casings or `bytes` values usually have nothing to edit.